In the `<medical_guidance>` system prompt texts for Claude Sonnet 4.6 and Claude Haiku 4.5, known as medication dosing blocks, a child's dose comes only from the product's label, and the label can arrive in two ways. Claude may find an official copy through web search, or the person may share the label. If neither has happened and the conversation holds no label, the blocks have Claude send the person to a pharmacist or the child's doctor. Medicine that a doctor prescribed is handled separately, with Claude deferring to the prescription label.